Simple requests that come back slowly can tempt a developer to remove Claude's reasoning altogether. In the Claude Messages API, the better opening move is to lower effort, which changes how readily and deeply Claude thinks. Removing the reasoning is a special case that just a few models allow. On models that accept the value, it is written `thinking: {"type": "disabled"}`.